A customer-support chatbot is moving off its workspace API key and onto tokens obtained with its cloud identity. The developer worries that the new tokens will have less access than the key did. A colleague, meanwhile, noticed that a rule made while creating an MCP tunnel shows a different permission.

In Workload Identity Federation, the federation rule, which maps an incoming JWT to a service account, sets the OAuth `scope` granted on the minted token. The default is `workspace:developer`, and it grants the same access as a workspace API key. Leaving the default in place gives the chatbot what it had before.

The colleague's rule differs because some products lock the scope on rules created from their own flow. The MCP tunnels create-tunnel modal is one example: the rules it creates are scoped to `workspace:manage_tunnels`.